**`access_control.allow_cidrs` and `access_control.deny_cidrs`**

These two lists in the Claude apps gateway's `gateway.yaml` allow or deny inbound requests by client IP address, written as CIDR ranges. Both are empty by default. The address they test is the one the gateway resolves after applying `trusted_proxies`. `deny_cidrs` is evaluated first, so a client it matches is rejected even when `allow_cidrs` matches too. Once `allow_cidrs` has any entry, the gateway is default-deny. The health endpoints `/healthz` and `/readyz` are exempt from `allow_cidrs`.